Picking the right migration guide after October 29, 2026 came down to what an integration was already calling. Code built on Claude's Usage and Cost API was pointed to "Migrate from the Usage and Cost API". Code that read `user_cost_report`, `user_usage_report`, `cost_report` or `usage_report` was pointed to "Migrate from the Claude Enterprise usage and cost reports". Those four endpoints are part of the Claude Enterprise Analytics API. Both groups received legacy status on that date, and both stayed supported.